# Troubleshooting: Claude Code says sandbox allow entries are ignored

**Symptom.** `/status` or `claude doctor` in Claude Code shows a warning like this:

```text
sandbox.filesystem.allowRead is ignored — managed settings set allowManagedReadPathsOnly, so only allowRead paths from managed settings are honored. The 3 entries in /home/you/.claude/settings.json will NOT apply (see https://code.claude.com/docs/en/settings#sandbox-settings).
```

**Cause.** Managed settings have turned on a lock that restricts a sandbox allowlist to its managed entries. There are two such locks:

| Lock in managed settings | Setting named in the warning | What still counts |
| :- | :- | :- |
| `allowManagedReadPathsOnly` | `sandbox.filesystem.allowRead` | `allowRead` paths from managed settings |
| `allowManagedDomainsOnly` | `sandbox.network.allowedDomains` | Allowed domains and WebFetch domain rules from managed settings |

Under either lock, the matching entries in the file that the warning names have no effect. The network version of the warning states that `only allowed domains (and WebFetch domain rules) from managed settings are honored`.

**Resolution.** Acting on this warning is optional. What to do depends on the outcome you want:

* **You need the access.** When your organization's managed settings set the lock, ask your administrator to add the paths or domains to those settings. That request alone does not silence the warning, which remains until your own copies of the entries are out of the named file.
* **You want the warning gone.** Delete the ignored `allowRead` or `allowedDomains` entries from the file the warning names.
* **The file is shared.** A project's `.claude/settings.json` may also serve teammates who are not under the lock. You can keep the entries for them and let the warning go on showing for you.